**Q: Where do I find my organization ID so I can pass it to the SDK's organization lookup? I assumed it works like every other `retrieve` call.**

A: No ID is needed for this one. In the Anthropic Python SDK, the organization lookup takes no arguments at all:

```python
org = client.beta.organization.retrieve()
```

With `client` as your SDK client, this method calls GET /v1/organizations/me and returns a `BetaOrganization`. The path ends in the fixed segment `me`, so it has no slot for an identifier. That sets it apart from calls such as `client.beta.organization.api_keys.retrieve(api_key_id)`, which do take an ID. The method belongs to the beta namespace, so keep `beta` in the call path: `client.beta.organization.retrieve()`.